Claude for PowerPoint can restructure a deck by reordering or re-sequencing its slides. The add-in accepts prompts like these:

- "Reorder slides to lead with recommendations first."
- "Add transition slides between each major section."
- "Create an agenda slide that reflects the current structure."

It is not recommended as a replacement for the user's judgment on narrative flow.